**Recipe: one shell helper for every deployment action**

Scheduled deployments in Claude Managed Agents (beta) run an agent on a cron schedule. Their four actions share one URL pattern, `POST /v1/deployments/{deployment_id}/` followed by `pause`, `unpause`, `archive` or `run`, so a single function covers them. Raw HTTP needs the beta header, which the SDK sets for you.

```bash
depl() {
  curl -fsSL -X POST "https://api.anthropic.com/v1/deployments/$1/$2" \
    -H "x-api-key: $ANTHROPIC_API_KEY" \
    -H "anthropic-version: 2026-10-21" \
    -H "anthropic-beta: managed-agents-2026-04-01"
}

depl "$DEPLOYMENT_ID" pause
depl "$DEPLOYMENT_ID" run
depl "$DEPLOYMENT_ID" unpause
```

The SDK equivalents are `client.beta.deployments.pause(id)`, `.unpause(id)`, `.archive(id)` and `.run(id)`. Type `archive` with care, since it is terminal.

The three calls above form a trial sequence for a new deployment. The pause holds the schedule, `run` creates a session immediately even though the deployment is paused, and the unpause hands control to the schedule once you are satisfied.

Your webhook handler sees only part of this. The pause and the unpause are lifecycle changes, delivered as `deployment.*` events along with creation, update, archiving and deletion. The `run` call produces no `deployment_run.*` event, because those report only scheduled runs starting, succeeding or failing. To check the trial, list the records with `GET /v1/deployment_runs?deployment_id=...` and find the one whose `trigger_context.type` is `"manual"`. A successful run carries the new `session_id`.